# Decision Guide: Which Ethical Concern Should You Name?

The lesson on ethics and responsible AI use in Claude Academy's AI Fluency for K-12 Educators asks you to identify the ethical concerns that matter most to you. That aim sits beside two others: applying Delegation (deciding what to hand to AI) and Diligence (owning what comes back) to student data decisions, and drafting personal commitments for AI use.

You choose one or two concerns from six listed tensions, or supply your own, and note why the choice matters in your context. Start from the question that you keep asking yourself.

- **"Who is in charge of how AI gets used here?"** Choose *student agency*, which asks whether control lies with the student, the educator or the system.
- **"Who gains from this, and who gets left out?"** Choose *equity of access*, which looks at who benefits from AI and who may be excluded because of access or resources.
- **"What does running these systems cost in energy?"** Choose *environmental impact*, which brings the energy use, compute demand or scale of AI systems into your ethical decisions.
- **Your worry is about students' thinking, their relationships or narrow perspectives.** Look at the remaining three tensions: *dependency*, *de-socialization* and *bias*.
- **None of these fits.** Name a different concern, since the exercise allows it.

If several apply, favor the ones that feel most important or most unresolved for you right now.

Once you have chosen, link the concern to the values that already shape your teaching. The course suggests doing so by settling what you will not delegate to AI and by defining what "useful" means in your own practice.